Luis added his colleague Mei by email address as a tenant administrator in Claude for Government. Mei reaches the admin portal, but she belongs to no organization and can't use Claude. Luis wants to get her placed today.

A temporary sign-in rule does it:

1. Add a sign-in rule for Mei's email domain that targets the intended organization.
2. Have Mei sign out and back in.
3. Remove the rule.

The rule isn't limited to Mei. While it exists, it applies to everyone on that domain who signs in. A person with no account gets one in the rule's organization, and a member of another organization whom the directory doesn't manage moves to it. Removing the rule undoes neither result, which is why Luis should remove it once Mei is in. If he prefers to avoid those side effects, he can contact Anthropic to place her.